**Q: I've shipped a few WKWebView screens, so I assume that for a Zoom virtual agent I should take my message handlers back out when the screen closes. Is that what the Zoom plugin for Claude recommends?**

That's correct. The virtual-agent skill in the Zoom plugin, a partner-built plugin in Anthropic's knowledge-work-plugins repository, ends its seven-step iOS WKWebView lifecycle with this instruction: "Remove message handlers during teardown." It is the counterpart of step three, where message handlers are registered before navigation. In between, the lifecycle presents the webview controller with the campaign URL, processes callbacks, and routes navigation and external links.